Two colleagues on a comic-book translation tool compare results. Both have `ANTHROPIC_API_KEY` exported and both ask the Anthropic CLI (`ant`) for the same profile, the saved login that `ant auth login` creates. One gets the profile and the other gets the exported key.

They named the profile in different ways, and from `ant` 2.17.0 that matters. The colleague who passed `--profile <name>` made the request ignore `ANTHROPIC_API_KEY`, `ANTHROPIC_AUTH_TOKEN` and `ANTHROPIC_BASE_URL`. The one who set `ANTHROPIC_PROFILE` left those three variables in charge, since they still win over a profile named that way.

To be sure of using the profile whatever the shell exports, both should pass the flag on 2.17.0 or later. One command is an exception: `ant beta:worker` ignores `--profile`.